Ten thousand synthetic residents, drawn from US Census data and positioned on a map of San Francisco, can be polled on a question neighborhood by neighborhood. Every one of them carries individual demographics, a personal history and a worldview, and they respond to the news in real time. Together they form a digital twin of the city's population called Sim Francisco, the second-place project at Anthropic's Claude Opus 4.8 Build Day hackathon.